**Summaries that copy source wording without quotation marks**

*Our news digest app switched to Claude Fable 5.1, and I keep spotting sentences lifted straight from articles with no quotes around them. What's the fix?*

This is a known difference: in document summaries, Claude Fable 5.1 reproduces unmarked source passages more readily than Claude Fable 5. Put one complete worked example in the system prompt of your Claude API request. It needs three parts: a user's request, a correct response, and a sentence saying why that response is correct.

For your digest, the request could ask how two outlets covered one event. The response would convey each outlet's reporting in indirect speech, with a single short phrase marked as a quotation. The rationale would point out that all other claims were reworded while the answer stayed specific and complete.